List Telemetry Destination Workspaces is a Claude API operation that lists the workspaces on a telemetry destination's workspace list. A telemetry destination is an OpenTelemetry destination registered for an organization, and the path identifies it by `destination_id`. Results are ordered with the newest entry first. The operation uses the GET method:

```
GET /v1/organizations/telemetry_destinations/{destination_id}/workspaces
```